Claude Managed Agents, available in beta, removes four items from a team's build list: the agent loop, the sandbox, the runtime and the tool execution layer. In their place it provides a fully managed environment. There Claude can read files, run commands, browse the web and run code securely, which makes the product a match for teams that want minimal infrastructure.